EFS (Enterprise Frontier Safeguards, in beta) is not a HIPAA-eligible service, and your Business Associate Agreement (BAA) doesn't cover it. On Claude Models on Google Cloud (Anthropic managed), do not send protected health information (PHI) to any workspace that uses EFS. Run workloads with PHI in a separate organization that has HIPAA readiness turned on.